**From a Slack question or a DSAR to the right plugin**

Slack questions of the "Is this a problem?" kind get triage from Claude for Legal's `product-legal` plugin, which also assesses feature risk, checks marketing claims and reviews launches against house risk calibration. Different tasks point to a different plugin. Answering a data subject access request (DSAR), reviewing a data processing agreement (DPA) from the controller or processor side, generating a privacy impact assessment (PIA), triaging PIA vs DPIA vs proceed, and watching policy drift away from practice are the work of `privacy-legal`.